**How to link Claude billing in Ramp Router**

Ramp Router, which appears in the Claude Marketplace as an AI router powered by Claude, gives businesses one endpoint for building with leading AI models. Its listing describes two account features. A business can bring its own provider accounts to Router, and it can use linked billing, a beta feature under which Anthropic bills the customer for Claude usage in Ramp Router. The points below cover what to check and decide.

1. **Confirm who bills your Claude Platform organization.** Linked billing is available if Anthropic bills the organization directly.
2. **Check which accounts can be connected.** Ramp Router accepts eligible provider accounts through supported connections, and a Claude Platform organization is among the accounts that the listing names.
3. **Link the organization in Ramp Router.** Once it is linked, the bill for the Claude usage there comes from Anthropic.
4. **Decide how to pay.** You can use an existing Anthropic commitment, or you can pay as you go.
5. **Review any credits you hold.** The listing warns that "Some credits can’t be used."
6. **Budget for any subscription on its own.** A subscription that Ramp Router charges is billed separately from the Claude usage that Anthropic bills.

A customer with linked billing may therefore see two distinct charges: Claude usage from Anthropic, and any Ramp Router subscription apart from it. Linked billing is in beta.